Which expiry dates matter for keeping a running Claude Enterprise MCP tunnel in service? Track the ones whose passing makes requests fail. A token that lapses 1 or 7 days after creation is the setup token, and a running install works without it. The dates that can take the tunnel down belong to three other credentials: the CA that signs the server certificate, the server certificate that identifies your proxy, and the connect token that the tunnel client uses.